Turning on Enterprise Frontier Safeguards (EFS), a beta offering, happens for a workspace on both Claude Platform on AWS and Claude Models on Google Cloud (Anthropic managed). The setup involves more than enabling the feature. On either platform, the customer also chooses the storage that the workspace will use and chooses its key as part of the same setup.